A food truck operator wants to talk to a lawyer but has practical questions first. Is he entitled to a consultation? Is his subject one that can be discussed? Is his location covered, and when is someone free?

Four tools in the LegalZoom connector for Claude line up, by name, with those questions. `check-attorney-consultation-entitlements` concerns consultation entitlements. `get_consultation_topics` covers the topics for a consultation, `get_valid_locations` covers valid locations, and `get_attorney_availability` covers when attorneys are available. These are four of the connector's eight tools, and its Claude marketplace listing gives only their names. Location is relevant because the listing describes the guidance from LegalZoom's network of vetted attorneys as jurisdiction-specific.